Systems administrator Kofi wants Claude Code's shell commands and file changes screened for safety, and he would rather not maintain bash scripts to do it.

The example migrated `hooks.json` in the plugin-dev hook migration guide (anthropics/claude-plugins-official) does this with two `PreToolUse` entries. Each has a matcher naming the tools it covers and a hook of `"type": "prompt"`, meaning an LLM evaluates written criteria and no script file is needed.

```json
{
  "PreToolUse": [
    {
      "matcher": "Bash",
      "hooks": [
        {
          "type": "prompt",
          "prompt": "Validate bash command safety: destructive ops, privilege escalation, network access"
        }
      ]
    },
    {
      "matcher": "Write|Edit",
      "hooks": [
        {
          "type": "prompt",
          "prompt": "Validate file write safety: system paths, credentials, path traversal, content secrets"
        }
      ]
    }
  ]
}
```

The `Bash` entry covers destructive operations, privilege escalation and network access. The `Write|Edit` entry covers system paths, credentials, path traversal and secrets in content.